**Python question: why does the Sonnet-plus-advisor example turn two other things off? Looks like boilerplate I could delete.**

Those lines change behavior. In Claude Managed Agents (beta), `subagents` and `workflows` are on by default in a `multiagent_20261001` block, so deleting them leaves both forms of delegation enabled. If you want a `claude-sonnet-5-6` agent that does the work itself and only consults a Claude Opus 5.6 advisor (a model the primary thread asks for guidance mid-turn), disable both explicitly:

```python
agent = client.beta.agents.create(
    name="Backend engineer",
    model="claude-sonnet-5-6",
    system="You implement backend features end to end.",
    multiagent={
        "type": "multiagent_20261001",
        "advisor": {"type": "enabled", "model": "claude-opus-5-6"},
        "subagents": {"type": "disabled"},
        "workflows": {"type": "disabled"},
    },
)
```

The Python SDK adds the `managed-agents-2026-04-01` beta header to this call for you. Claude Opus 5.6 is a redacted advisor, so your client won't see the advice text.